**Q: I want to pull Anthropic's TypeScript SDK into my project from its GitHub code. What options are documented?**

The CONTRIBUTING.md of anthropics/anthropic-sdk-typescript describes two ways to use the Anthropic SDK for TypeScript from source. One is to install it from git, and the other is to link to a cloned copy of the repository. Installing from git takes a single command:

```sh
$ npm install git+ssh://git@github.com:anthropics/anthropic-sdk-typescript.git
```

The linking route starts with cloning the repository to your machine. You then connect that local copy to your own package, and the guide shows how to do this with either `yarn link` or `pnpm link --global`.